An executive assistant at a logistics company is checking which Claude add-ons touch schedules and meeting records. His manager often asks what was on the calendar last week and what was said in a particular call, and he wants to know exactly which operations an add-on lists before he connects it.

The Tana listing in the Claude marketplace names its tools, and five of them concern calendars, events and meetings:

```
listCalendars
listEvents
readEvent
createEvent
readFullTranscript
```

By their names, listCalendars, listEvents, readEvent and createEvent cover calendars and events, while readFullTranscript relates to the meeting transcripts that Tana brings to Claude as context. The assistant can see the full tool list at claude.com/marketplace/plugins/tana, the same page that carries the Add to Claude button.